`q=`, `user_ids[]=`, `page=`, and `actor_ids[]=` are query parameters on the Claude apps gateway admin API. The first three belong to `/v1/organizations/spend_limits/effective`, and `actor_ids[]=` belongs to the cost report at `/v1/organizations/analytics/cost`, which requires gateway v2.1.317 or later. All four travel in GET query strings, so any proxy or load balancer in front of the gateway writes them to its access logs. A `page=` token holds the last row's identifying values encoded as base64url. If your PII log policy is strict, scrub these parameters at the proxy or load balancer.